**Ending a worker's token for a session in Python**

After a sandbox is stopped by hand on self-hosted Claude Managed Agents, the next job is to end the token that the worker holds for the session. Force-stopping the session's entry in the environment's queue, called its work item, does this. It's an administrator's action, and the Python SDK offers it in the `beta` namespace:

```python
client = Anthropic()

work = client.beta.environments.work.stop(
    "<session_id>",
    environment_id="<environment_id>",
    force=True,
)
print(work.state)
```

The printed state to look for is `stopped`. If the session has been deleted, expect a `404` error.